The `/alts-brief` skill in Anthropic's Claude for Financial Advisors plugin gives Claude two instructions for handling transactions from alternative-investment platforms. Each transaction is classified by its type and not by whether its amount is positive or negative, because the skill says signs are not a reliable indicator of direction in this data. Claude must also sort by trade date itself before calling anything "recent", since activity may arrive ordered by when it was last edited.